**Can a re-run rescue a failed case's score?**

*Teammate and I disagree. Our eval for a Claude support bot re-runs failures once. I say a pass on the re-run counts, and that we can drop the first attempt from the cost total since we discarded it. She says no to both.*

On scoring, she is describing the default. Strict per-attempt scoring treats a case that passed only on retry as a fail. Your team may change that rule, but it should be a deliberate decision and not a side effect of how the runner was coded.

On cost, she is simply right. Every attempt is counted, whichever scoring rule you choose. The discarded first attempt and the re-run both go into the total.